# Code review: history cleanup that breaks after a fallback

A Python chat service streams from the Claude API with server-side fallback, the beta (`server-side-fallback-2026-07-01`) that retries a refused request on another model. Each handover appears as a `fallback` content block. The pull request adds this cleanup before the assistant turn is resent:

```python
history_blocks = [b for b in content if b["type"] != "fallback"]
```

**Comment 1: don't strip the marker.** The API relies on where the `fallback` block sits to validate the thinking on either side of it. A request that carries thinking from both sides is rejected when the block is absent or relocated. Keep each `fallback` block at the position where it arrived.

**Comment 2: the filter targets the wrong blocks.** After a refusal partway through a stream, the first model's output precedes the marker. From that earlier part, remove `thinking`, `redacted_thinking` and `connector_text`, which is the text that some responses hold between tool calls. All `text` blocks stay, and so does every block following the last marker. For a service without tools, the fix is:

```python
marks = [i for i, b in enumerate(content) if b["type"] == "fallback"]
last = marks[-1] if marks else 0
drop = {"thinking", "redacted_thinking", "connector_text"}
history_blocks = [
    b for i, b in enumerate(content)
    if i >= last or b["type"] not in drop
]
```

This removes something only when blocks precede the last `fallback` block, which is the mid-stream case. A request that enables Resumable Messages follows different rules for what stays in `content`.

**Comment 3: keep the beta on follow-ups.** Once the history contains a `fallback` block, every request that sends it needs a `server-side-fallback` beta. Omitting `fallbacks` from a later request doesn't lift that requirement.